Every time Claude cannot read a link, Oluwaseun's recipe-import tool shows the same "Something went wrong" banner. Users complain, and he wants a distinct message for each cause.

The Claude Messages API gives him a code to branch on. When the `content` of a `web_fetch_tool_result` block is a `web_fetch_tool_result_error` object, its `error_code` is one of ten values: `invalid_tool_input`, `url_too_long`, `url_not_allowed`, `url_not_in_prior_context`, `url_not_accessible`, `unsupported_content_type`, `too_many_requests`, `max_uses_exceeded`, `unavailable` or `content_too_large`. This list differs from the six web search error codes, so Oluwaseun writes a separate lookup table for fetches with one banner per value.

```json
{
  "type": "web_fetch_tool_result",
  "tool_use_id": "srvtoolu_def456",
  "content": {
    "type": "web_fetch_tool_result_error",
    "error_code": "url_not_accessible"
  }
}
```